Two colleagues who run a Claude-powered homework helper disagree about testing. One wants a retired teacher to grade a handful of answers carefully by hand. The other wants a much longer list of questions scored by a script or by another model.

Anthropic's Claude Cookbook guide on retrieval augmented generation (July 2, 2024) includes a reference answer on this tradeoff. When building evaluations for Claude, a larger volume of test cases with automated grading is preferable to fewer test cases with high-quality human grading. That favors the second colleague's plan: collect many test cases and grade them automatically.

The same guide shows one way to do it. Its end-to-end evaluation covers 100 questions, and in the recorded run Claude 3.5 Sonnet judged each answer generated by Claude 3 Haiku against a known correct answer. The guide warns that full evaluations take a while and may hit rate limits.